**Why instructions add up while on/off can differ by channel**

A Slack channel's instructions for Claude add to those of its workspace. Whether Claude is on works another way: a channel can turn Claude on even though its workspace keeps Claude off. The difference exists because no single rule governs all Claude Tag settings. Each one has a separate inheritance rule, as well as separate values and limits. Developers in Claude Enterprise organizations who use the beta Claude Tag API should check these per setting.